Dynamic filtering for web search comes with a tool variant meant for Claude 4.6 and later models, a group that includes Fable and Mythos. Three situations call for the other class, `WebSearchTool20250305()`: an older model, Vertex, or a Foundry deployment hosted on Azure. When none of them applies, C# code using the Anthropic SDK declares web search on the non-beta Claude API path as `new ToolUnion(new WebSearchTool20260318())`.